Plugin hooks in Claude Desktop on 3P run in different places depending on where the plugin came from. A plugin from one of the administrator's marketplaces runs its hooks in tasks, chats, and Code sessions, and so does a plugin that the user uploaded. A plugin in the `org-plugins/` directory runs its hooks in tasks and chats, but not in Code sessions. Hooks in chats need version 1.52386.0 or later, and marketplace hooks in Code sessions need 1.32352.0 or later.